**Lab exercise: one Claude Enterprise MCP tunnel, two Helm installs**

*Setup.* A Claude Enterprise MCP tunnel is served from two Kubernetes clusters, both installed with Helm, and the whole tunnel is being removed. Stopping the stack and deleting credentials happen once per install, using that install's cluster context, name and directory. The commands assume `values.yaml` and the name `mcp-tunnel`. An install with another name uses its own name throughout.

*Part A, after an Owner removes the connectors.* In each cluster, scale to zero, wait for the gateway pods to go, and uninstall:

```bash
kubectl -n mcp-tunnel scale deployment/mcp-tunnel --replicas=0
kubectl -n mcp-tunnel wait --for=delete pod --timeout=330s \
  -l app.kubernetes.io/instance=mcp-tunnel,app.kubernetes.io/component=gateway &&
  helm uninstall mcp-tunnel -n mcp-tunnel
```

Suppose the wait times out in the second cluster. Look for a stuck pod with `kubectl -n mcp-tunnel get pods` before running the commands again.

*Part B, after the Owner revokes tokens and archives the tunnel.* List Secrets in each cluster with `kubectl -n mcp-tunnel get secrets`. Setup stores the certificate authority (CA) and server certificate in `mcp-tunnel`. The Secrets you create are `tunnel-connect` (connect token), `tunnel-setup` (setup token), `tunnel-ca` (your own CA) and `tunnel-tls` (your own server certificate). Replacing a connect token or your own CA changes a name, so the two clusters need separate lists.

If the first cluster shows `mcp-tunnel`, `tunnel-connect` and `tunnel-setup`, name all three:

```bash
kubectl -n mcp-tunnel delete secret mcp-tunnel tunnel-connect tunnel-setup
kubectl -n mcp-tunnel get pods,secrets
```

*Expected result.* The last command shows nothing from the install. The one exception is renewal pods that stay on Argo CD, which doesn't apply to these Helm installs.